**A bug fix that stays a bug fix**

Reviewers who asked for one fix want the neighboring code left as it was: no tidying, no refactor, no bonus features, and no added configurability on something simple. They also want functions that weren't modified to stay free of new docstrings, comments and type annotations, with comments appearing only where the logic fails to explain itself. Claude Opus 4.5 and Claude Opus 4.6 tend to overengineer, so these expectations are worth stating when the behavior shows up. In Anthropic's sample anti-overengineering prompt, they appear under the labels Scope and Documentation.